Sixteen cents per attempt yielded a 62.7% score on Anthropic's internal agentic-coding benchmark, where the repositories' own tests grade each task. The same model at its default `high` effort scored 77.8% for $0.33 USD, so the cheaper setting kept about 48% of the cost per attempt and lost about 15 points. Each setting had one attempt per task and no advisor model. The $0.16 USD configuration was Claude Sonnet 5.5 at `medium` effort.